"Where are the grading criteria actually kept?" asks Amara, a curriculum designer whose team runs an agent that produces lesson plans. She expected to find a paragraph of criteria and is unsure whether it might instead live in a separate file.

Either is possible. In the Anthropic Terraform provider (public beta), the `anthropic_beta_deployment` data source reads a deployment, a configured instance of an agent. Under `initial_events`, the events sent to each session immediately after creation, `user_define_outcome.rubric` describes how to grade the outcome, and it is either text or a file reference. The two read-only paths are:

```
initial_events.user_define_outcome.rubric.file.file_id
initial_events.user_define_outcome.rubric.text.content
```

The first holds the ID of the rubric file. The second holds the rubric content itself. Amara's engineer therefore checks both `file` and `text` when looking for the criteria.